Without an example of good work, Claude Cowork has to guess how a product requirements document (PRD) should be structured and how deep it should go. Showing it a PRD the user already trusts removes both guesses and sets the quality bar for the draft. In practice the user places that document in the folder Cowork works from and names it in the prompt, as in "match the depth of PRD-bulk-export.docx".